**Why claude.ai members still see the old plugin version**

Members in claude.ai chat or Cowork can still have the earlier version of their organization's plugin after a developer commits a change. On a Team or Enterprise plan with the plugin rolled out through organization settings, two things must be true before members get the update. The new version has to be on the repository's default branch, and the plugin marketplace (the repository that lists the plugin) has to have synced since then. The mechanism that reads that branch and delivers the version is organization sync.